**I read that fewer input tokens make Claude faster, but also that I should prefetch data and return bigger tool pages. Aren't those contradictory?**

They are opposite trades toward the same goal. Sending fewer tokens shrinks each request to the Claude API. Prefetching (your code runs the predictable first tool call and puts its result in the first user turn) and bigger pages (each lookup returns more rows) add input tokens so that the agent makes fewer calls. Every call carries its own time to first token (TTFT), the wait before any response appears, so fewer calls means paying TTFT fewer times. Use prefetch for a lookup the task always does first, and bigger pages where tasks page through long results.